Keeping an agent connected past the life of one OAuth access token requires a refresh, and self-hosted Claude Managed Agents can perform it only when it is allowed to reach the token endpoint. Without that permission, the agent loses its OAuth-protected Model Context Protocol (MCP) server at the moment the token expires. An allowed hostname doesn't cover its subdomains, so listing a parent domain isn't enough. The remedy is to put the token endpoint's exact hostname in the settings file's allowlist, `mcp.allowed_hostnames`.